**The dedicated async thread pool in the Anthropic Java SDK**

The dedicated pool that version 3.12.0 of the Anthropic Java SDK introduced on 2026-11-20 holds up to 64 threads. It took over two kinds of work: async requests, and callbacks chained onto the futures that those requests return. The HTTP client's threads and the common pool stopped running this work. The pool has a saturation rule: when all 64 threads are busy, a task runs in the thread that submits it, and that thread can be the one that made the call.